**Q: I assumed `exit 0` from my Claude Code `PreToolUse` hook meant "approved." Isn't that right?**

No. For a `PreToolUse` hook, exit code 0 with nothing printed tells Claude Code that the hook has no decision to report. The tool call then carries on through the normal permission flow.

A typical script that blocks `rm -rf` ends with this branch:

```bash
else
  exit 0  # no decision; normal permission flow applies
fi
```

If Claude runs `rm file.txt`, the script reaches that line, and the regular permission flow handles the call. The hook is able to deny a call by printing JSON with `permissionDecision` set to `"deny"`, but silence never counts as an approval.